**How do I see why the Admin API rejected my `ant` command?**

*I'm setting up customer-owned storage for Enterprise Frontier Safeguards with the `ant` CLI. One request got refused and a block of output appeared in my terminal. Which part should I be reading?*

That output is the full response body, which the `ant` CLI prints whenever the API refuses a request. Find the field at this path:

```
error.details.error_code
```

In other words, open the `error` object, then `details`, and read `error_code`. That's the value to look for when an Admin API request for customer-owned storage in Enterprise Frontier Safeguards (EFS, in beta) is refused. If the failure is a 401 error, get a new `org:admin` access token, since those are short-lived.